Fixing the effort level so that people cannot change it is handled through a managed setting in the Claude Agent SDK for TypeScript. Release 0.3.340 brought that setting into the SDK's `Settings` type. Anyone looking for the field that pins an effort level in place will find it under the name `lockedEffortLevel`.